**Reading Claude's text as a stream in Python**

To process Claude's reply as a stream, Python code using the `anthropic` library needs two things: a call that opens the stream and something to loop over. According to the reference answers in the Claude Cookbook's retrieval augmented generation guide, published July 2, 2024, the loop runs over the `stream.text_stream` attribute, and the call that starts it is `client.messages.stream()`. This fragment collects the streamed text in a list:

```python
# stream was opened with client.messages.stream()
pieces = []
for text in stream.text_stream:
    pieces.append(text)
```